**Worked Example: A Multi-Program Annual Impact Report, Built in Stages with Claude**

Suppose a nonprofit's program director needs a 40-page annual report covering several programs, followed by slides for a board meeting. A report this complex is best developed with Claude incrementally, because each stage gives the director a chance to review and redirect before the full document is produced.

After uploading the program data, the director sends the first prompt:

> Analyze the data and create an executive summary with key metrics.

Claude searches the data for the strongest evidence of impact and writes an opening section for busy executives. The director reviews it. If the emphasis is wrong, only this section has been written, so this is the moment to change course. The second prompt follows:

> Now develop the program outcome sections with visualizations.

The third prompt adds the closing material:

> Add the financial overview and forward-looking goals.

The director can compare the growing draft with the parts of a comprehensive impact report from Claude: Executive Summary, Program Overview, Outcomes & Impact, Participant Demographics, Narrative Elements (stories and quotes), Financial Overview, and Forward-Looking Goals.

With the report finished, the director stays in the conversation and asks Claude to convert it into a 10-slide PowerPoint presentation for the board meeting. The request tells Claude to lead with impact, rely heavily on visuals and keep text minimal, including the key data points while focusing on story and achievement.